Internal-organization setup for Enterprise Frontier Safeguards (EFS, in beta) serves one group: companies that offer EFS to their own customers and want it for their staff's use of Claude too. Two other groups begin elsewhere. A company with no customers to serve Claude to follows the regular EFS setup on Claude Platform. A company whose customer traffic runs on another platform starts by checking EFS availability.